Failed turns are one thing to prevent before replacing self-hosted Claude Managed Agents 0.20.0 with an older release. The sessions at risk are those using async tools, and each should run to completion and be archived before 0.20.0 stops. A separate effect is that some work does not run between the rollback and the next upgrade. That pause applies to scheduled deployments, which can stay exactly as they are.